`az rest --method PATCH` against Microsoft Graph sets one user's extension attribute for the Claude Office add-in. Replace `<upn>` with the user's UPN (an identifier like `alice@acme.com`), `<key>` with the attribute name and `<value>` with the setting:

```bash
az rest --method PATCH \
  --uri "https://graph.microsoft.com/v1.0/users/<upn>" \
  --body '{"extension_c2995f3111e74882b7a7ef9def0a0266_<key>":"<value>"}'
```

This is the normal path for non-secret keys such as regions and project IDs. A secret (`gateway_token`, `google_client_secret`) set this way lands in shell history and the conversation transcript. If that is a problem, the bulk CSV path avoids it.